**Forum answer: "Where do I put `max_uses` for my Managed Agents advisor?"**

> I set up an agent in Claude Managed Agents and want an advisor with a usage cap and caching. I also never see an `advisor_tool_result` block. What am I missing?

You are looking for parts of a different integration. An advisor, the second model that your main model consults, exists in two places on Claude Platform.

In Claude Managed Agents (CMA) you write no tool definition for it. You set the `advisor` member of the agent's `multiagent` block to this value, with your advisor model filled in:

```
{"type": "enabled", "model": ...}
```

That form has no `max_uses`, `max_tokens` or `caching` option, so there is nowhere to put your cap. The advice reaches you as thread events on the session's event stream, which explains the missing block: CMA does not deliver advice in `advisor_tool_result` blocks.

Those blocks belong to the advisor tool (beta) of the Claude API. There the advisor is an entry in `tools`, and a Python request goes through `client.beta.messages.create(...)` with `betas=["advisor-tool-2026-03-01"]`. The header equivalent is `anthropic-beta: advisor-tool-2026-03-01`. You carry the conversation yourself: before the next turn, append the whole `response.content` to `messages`, keeping every `advisor_tool_result` block.

If you move to the tool for its `caching` option, pick the value once. Altering `caching`, switching `model` or dropping the tool edits `tools`, and that invalidates the thinking blocks already in the history. Make such changes when a new conversation begins.